**Q: How do I keep developers from loading plugins or MCP configs into Claude Code through command-line flags?**

Use `disableSideloadFlags` in your organization's managed settings. It makes Claude Code reject four flags at startup: `--plugin-dir`, `--plugin-url`, `--agents` and `--mcp-config`. The key requires Claude Code v2.1.193 or later.

Cloud sessions react differently. There, Claude Code starts the session and ignores the server-delivered `--mcp-config` servers instead, with some exceptions, such as those listed in the `disableSideloadFlags` entry of the settings reference.

Because `disableSideloadFlags` is managed-only, Claude Code reads it only from a managed source. Placing it in a user or project settings file has no effect.